**File storage size as a memory tool safeguard**

File storage size is one of the safeguards left to your application when it implements Claude's memory tool. On the storage side, the application should keep track of how big each memory file is and set a ceiling on its growth. On the reading side, it can consider a cap on the number of characters the `view` command returns. When output is cut short this way, Claude can page through the remaining content using `view_range`.